**Block** is an option of Claude Tag's **Channel member edits** setting, which governs whether Slack channel members can edit a channel's instructions for Claude. Set on a workspace's page or on the **Slack** page, it locks channel instructions across every channel beneath that page. Channel managers are the exception: in a channel assigned to them, they can still edit instructions, change the default model and change **How Claude participates** from the **Configure** page.